One to three colors chosen from Red, Green and Blue, with Green preselected, can be requested in an MCP (Model Context Protocol) elicitation with this JSON schema:

```json
{"type": "array", "title": "Color Selection", "minItems": 1, "maxItems": 3, "items": {"type": "string", "enum": ["Red", "Green", "Blue"]}, "default": ["Green"]}
```

Because the schema describes an array, the default is written as `["Green"]`. The values are shown without separate display names, which makes it the multi-select enum without titles from proposal SEP-1330, created 2025-08-11. That document captures the accepted design only, and the current specification may have moved on from it.